A tool call that begins streaming from Claude Opus 5.6 does not always finish. With strict tool use or structured outputs, the stream can end on an `error` event and leave the call incomplete, in which case the client discards it without running it or returning it. Silence alone is not a failure: events can be up to 30 seconds apart because the pieces are larger, so short idle timeouts should be extended. What identifies an unfinished call is a missing `content_block_stop` event.